**Auto-fix pull requests and iterating after a PR**

Auto-fix pull requests is the Claude Code feature that has Claude monitor a pull request automatically. The manual route works too, because a Claude Code cloud session stays live after its pull request is created. You can paste CI failure output or reviewer comments into the session's chat and ask Claude to address them, all within the same conversation that produced the PR.